**Why does my Bedrock model name start with a word before `anthropic`?**

*From a newcomer copying a sample:* The example I pasted uses `global.anthropic.claude-opus-4-6-v1`. Is `global` part of the model's name? A colleague's config has `jp.` in that spot.

**Answer:** That first segment is a routing prefix placed in front of the base model ID. With `global.`, Amazon Bedrock uses global cross-region inference for Claude Opus 4.6, routing the request dynamically for maximum availability.

Every other prefix identifies a regional endpoint and is named after its geography. Your colleague's `jp` stands for Japan, and `au` stands for Australia. Regional endpoints keep traffic routed through their specific geographic regions.

Before swapping prefixes, check which endpoint types your model offers on Bedrock, because the available set depends on the model.